The Zoom Revenue Accelerator API has the base URL `https://api.zoom.us/v2`, according to `revenue-accelerator.md`, the reference file in the partner-built Zoom plugin for Claude. The same file names the canonical OpenAPI JSON for the product area, which Zoom hosts on its API Hub:

```
https://developers.zoom.us/api-hub/iq/methods/endpoints.json
```

For authentication details, the file points to a separate reference, `authentication.md`.